# Two kinds of prompt in the QuickDesign UGC pipeline: image edits and video segments

Claude writes prompts for two models when it follows the UGC video pipeline of the QuickDesign skill (quickdesign plugin, anthropics/claude-plugins-community). nano-banana-2 edits still reference images, and Seedance 2.0 turns a reference image into a spoken segment. Both kinds of prompt use `@Image1`, the label for the supplied image, and both leave certain words out.

| | nano-banana-2 edit prompt | Seedance 2.0 segment prompt |
|---|---|---|
| Anchor phrase | "match the lighting and grain of @Image1" | "@Image1 in the same exact setting throughout." |
| What the anchor is for | The right anchor for UGC footage | Location continuity |
| Left out | "photo-realistic", "studio quality", "8K" | Verbatim identity descriptions; lists of wanted ambient sounds |
| The skill's reasoning | Quality-upgrade words trigger regeneration | `@Image1` carries identity; suppression lines stay minimal |

A segment prompt has five lines. After the setting pin come one sentence of action or state, then `He/She/The person says: "<verbatim quoted speech>".`, then `No music score. No subtitles or on-screen text.`, and finally `Vertical 9:16 format.`

That text is passed with `-p`. Segment 1 is generated first and on its own, as a reference-to-video (R2V) call:

```bash
quickdesign video generate \
  --provider seedance \
  --reference-image <seg1-ref.png> \
  --aspect-ratio 9:16 --duration <Ns> --resolution 1080p \
  --wait -o <seg1.mp4> \
  -p '<prompt using @Image1 reference syntax>'
```

No audio flag appears in the command because `--generate-audio` is enabled by default, so the segment comes back with native audio.